**Skill, command, hook: three triggers**

Skill, command and hook are component types of a Claude Enterprise plugin (a package that extends Claude for an organization's members), and each starts differently. A skill is a set of instructions and files; Claude loads it when a task calls for it. A command is a saved prompt; a member runs it by typing `/` followed by its name. A hook is an action; it runs automatically when an event occurs in a session, for example before Claude uses a tool.